**ankra-applications**

`ankra-applications` is an agent skill in the Ankra plugin for Claude that takes source code from a Git repository to a running deployment on one or many Ankra clusters. It covers registering an application and the files generated for it: a Dockerfile, a chart, and the pipeline file for Ankra Pipelines, found at this path:

```
.ankra/pipeline.yaml
```